A computational biologist uses AI chat for a weekly analysis routine, but she has to sit there and type each instruction in turn. The moment she leaves for a meeting, progress stops.

"Learn to work agentically," a part of the beta Claude Academy course AI Fluency for Scientists, names this limit: in a chat you direct every step, so the AI saves you time only while you are there. Working agentically means handing over a whole workflow instead. This part of the course teaches how to make that handoff and how to know whether you can trust the result. She finishes it with two things: a tested skill that does part of her work the way she would, and an agent that reports on her field every week.